**Before I put this in our runbook: is the Claude Tag API generally available? A teammate on a non-Enterprise plan wants to try it too.**

No on both counts. The Claude Tag API is in beta, and its beta header is `experimental-claude-tag-2026-10-21`, so record that exact value in the runbook. Access is limited to Claude Enterprise organizations, which means your teammate can't use it from an organization on another plan. For an Enterprise organization, the API lets you read which Claude Tag settings apply in each Slack channel, see where each value comes from, and see where Bundles (named sets of access such as connectors and repositories) are attached.